An engineering manager at a logistics company wants her team to hand Claude Code tasks that run away from their laptops, each with a prepared set of network rules and installed dependencies. Before planning anything, she needs to know who on the team is eligible.

What she has in mind is a Claude Code cloud session, and the settings it runs with come from a cloud environment. Cloud environments apply to cloud sessions, so access to them follows the plans that offer those sessions. Pro, Max, Ultra, and Team plans all have cloud sessions. Enterprise carries an extra condition: a user there needs a seat that includes Claude Code. If her company is on Team, cloud sessions are available to her developers. If it is on Enterprise, her first check is whether each developer's seat includes Claude Code.